Pulling company context from Dust into a coding session while it is under way is the job of a skill written by one of Dust's engineers. The same team has pull requests reviewed through a GitHub Action, gets ready-for-review PRs out of well-scoped tasks, and has a partner for everyday coding. According to Anthropic's case study of Dust, the tool used in these ways is Claude Code.